When should a developer open status.anthropic.com? One occasion is a Claude API failure that continues after several retries with exponential backoff and stems from a temporary Anthropic service issue or a bug in API processing. Retrying comes first, since this class of error is retryable, and the status page is the step for persistent cases. The error in question is HTTP 500 Internal Server Error, whose type is `api_error`.